**I assumed MCP elects a brand-new pair of release managers for each release. Is that how it goes?**

No, the roles rotate. The Model Context Protocol (MCP) project has a primary and a secondary release manager, and whoever serves as secondary moves up to primary for the following release. That leaves the secondary seat open, so the Core Maintainers (the group that provides project-wide technical leadership) select a new secondary release manager before planning for that next release starts.

The normal route to primary therefore runs through a turn as secondary. One exception covers the start of the rotation: the primary release managers for the first release do not need to have served as secondary release managers.